`claude_plugin_security_scan_completed` means a security scan of a plugin finished and produced a verdict. Its companion in the Claude Compliance API feed (`GET /v1/compliance/activities`) is `claude_plugin_security_scan_override_updated`, which covers two situations: an administrator allowed a plugin version despite the scan's verdict, or that allowance was revoked. Both names are valid values for the `activity_types[]` filter.